**Console or AWS Marketplace: where to fix payment details**

Developers on Claude Platform on AWS check their payment details in AWS Marketplace, while other Claude API users do so in the Claude Console. The prompt to go looking is a failed request that reports trouble with billing or payment information. In the response, that failure shows as HTTP 402, and the error's `type` field holds `billing_error`.